**Which capability a role needs to create artifacts or use artifact apps**

For someone in a custom role on a Claude Enterprise plan to build artifacts from chat (web or Claude Desktop), create and publish them from Claude Code or Cowork, or share chat and Cowork artifacts inside the organization, the role needs the capability named Artifacts. The same capability decides access to artifacts installed as apps (beta): admins won't find a dedicated one for apps, and a role lacking Artifacts leaves its users unable to use them.